How does a developer try a Claude API feature that is still experimental, or a new model capability that the standard API does not include yet? Access comes through a beta header. Cloud environments in Claude Managed Agents are a concrete case: these beta sandbox configurations, which give every session an isolated Linux container, require the beta header `managed-agents-2026-04-01`.